Match day at a cricket-statistics site produces two declined Claude API requests that look alike in the logs, and the developer can't tell whether the backup model said no or never got a turn. The site uses fallback, which retries a refused request on another model, and two response fields help separate the cases.

If every model declined, the response is the refusal of the last model, and `model` holds that model's name. If the fallback model was rate limited or overloaded and so couldn't run, `stop_details.recommended_model` names a model.

Rate limiting and overload aren't the only situations in which no fallback runs, so these two fields won't account for every case. After identifying the cause, the developer can resend the request to another model from the site's own code when the refusal category allows it.